**What's the full kubectl line to stop one dynamic workflow run on self-hosted Claude Managed Agents? Our values file has `earlierNames: true`, if that matters.**

It matters: with `earlierNames: true` in the server values file, use the earlier object names in these commands. With the standard names, first list the open workflow runs (background executions of agent-written scripts, a beta feature) to find the IDs:

```bash
kubectl -n cma-server exec deployment/cma-server -- /usr/local/bin/cma-server sched -config /etc/cma-server/config.yaml runs
```

Then put `end-run` in place of `runs`:

```bash
kubectl -n cma-server exec deployment/cma-server -- /usr/local/bin/cma-server sched -config /etc/cma-server/config.yaml end-run <session-id> <run-id>
```

Use `end-run <session-id> --all` to end all of that session's runs. A run that you end can't be resumed.